Mark Mollenkopf is Director of Software Engineering at Mid-Ohio Food Collective and the person who built FreshTrak, whose first iteration came 17 years before Anthropic's case study. FreshTrak records pantry visits so that every neighbor is welcomed consistently and never has to repeat information already shared. Recalling almost a decade of dot voting on ideas, Mollenkopf said: "We could only ever go after a fraction of them, because there was time, there was money, there was knowledge."